**Agent, session or environment: a map of where each setting lives**

Claude Managed Agents spreads configuration over three objects in the Python SDK's `client.beta` namespace. Knowing which object owns a setting shows which call to edit.

**The agent holds identity and tools.** `client.beta.agents.create` takes `name`, `model` (for example `"claude-opus-5-6"`), the system prompt as `system` (for example `"You are a senior code reviewer."`) and `tools`. Built-in tools arrive through an `agent_toolset_20260401` entry, and custom tools can share the same list. A custom entry declares its input as a schema and states its own permission policy:

```python
{
    "type": "custom",
    "name": "run_tests",
    "description": "Run the test suite",
    "input_schema": {
        "type": "object",
        "properties": {
            "test_path": {"type": "string", "description": "Path to test file"}
        },
        "required": ["test_path"],
    },
    "permission_policy": {"type": "auto"},
}
```

**The session holds one run's particulars.** It points to an agent that already exists and to an environment, and it adds a name and mounted resources.

```python
session = client.beta.sessions.create(
    agent={"type": "agent", "id": agent.id, "version": agent.version},
    environment_id=environment.id,
    async_tools={"type": "enabled"},
    title="Code review session",
)
```

A `resources` list on the same call mounts items such as a GitHub repository. A session can also override `model`, `system` or `tools` for itself alone, through the `agent_with_overrides` form of `agent`.

**The environment holds network reach.** In `limited` mode, any site read through `web_search` or `web_fetch` has to appear in `allowed_hosts`, and listing it exposes that host to the sandbox too. For jobs whose sites are unknowable ahead of time, `unrestricted` is the other mode. It grants full egress to the entire sandbox, so the user should choose it knowingly, and secrets and sensitive files should stay outside.